**Shrinking tool results in a Claude API application**

Whatever a tool returns becomes input that the model reads, so a tool such as `get_all_policies()` fills the context with every policy even when one claim is in question. A tool shaped like `get_policy(claim_id)` returns only the relevant policy. Where a list is really required, parameters can bound it: `limit` for the number of items, `fields` for the attributes returned and `date_range` for the period covered. Tools built to fetch one targeted item are called narrow accessors, and they are the preferred design for lowering Claude API input tokens.